Priya is building a desktop assistant for travel agents. It already connects to a server that offers a weather lookup, and she now needs the message that makes the server run it.

In the Model Context Protocol (MCP) specification version 2026-07-28, a client invokes a tool provided by the server with the JSON-RPC method `tools/call`. The message type is `CallToolRequest`, and all four of its fields are required:

```ts
interface CallToolRequest {
  jsonrpc: "2.0";
  id: RequestId;
  method: "tools/call";
  params: CallToolRequestParams;
}
```

Priya sets `jsonrpc` to the literal `"2.0"`, supplies an `id` because this is a request that expects a response, and sets `method` to `"tools/call"`. The `params` value is a `CallToolRequestParams` object, which names the tool to run. If she leaves out any of the four fields, the message is not a valid `CallToolRequest`.